Adding an SDK to the official Model Context Protocol (MCP) set, or retiring one that is already official, passes through two steps in order. Working group consensus is the first step and Core Maintainer approval is the second, so consensus by itself does not change the roster. Proposals of both kinds are evaluated by the MCP SDK Working Group, whose scope includes the official SDK roster.